# Acceptance criteria: split-endpoint OAuth over an MCP tunnel

**Scope.** The team keeps its authorization server's source-IP allowlist and prefers not to add Anthropic's egress ranges. Left that way, the allowlist stops Anthropic's back end from reaching `/token`, `/register` and the discovery endpoints, and OAuth fails. The agreed remedy, using MCP tunnels on Claude Platform (research preview), sends those backend-to-backend calls through the tunnel and leaves the browser's `/authorize` request on the existing public hostname. The work is complete when all three criteria pass.

**Criterion 1: the tunnel proxy has a route for the authorization server**, and it was restarted afterward (`docker compose restart mcp-proxy`, or `helm upgrade`).

```yaml
routes:
  mcp: http://your-mcp-server:8080
  auth: http://your-auth-server:8080
```

**Criterion 2: the authorization server's `/.well-known/oauth-authorization-server` response splits its endpoints.** Exactly one URL names the allowlisted host.

```json
{
  "issuer": "https://auth.<tunnel-domain>",
  "authorization_endpoint": "https://<your-allowlisted-host>/authorize",
  "token_endpoint": "https://auth.<tunnel-domain>/token",
  "registration_endpoint": "https://auth.<tunnel-domain>/register",
  "code_challenge_methods_supported": ["S256"]
}
```

**Criterion 3: the MCP server's `/.well-known/oauth-protected-resource` response names the tunnel issuer.**

```json
{
  "resource": "https://mcp.<tunnel-domain>",
  "authorization_servers": ["https://auth.<tunnel-domain>"]
}
```

**Reviewer's cross-check.** The value in `authorization_servers` is the same string as `issuer` in criterion 2, and both use the `auth` hostname on the tunnel domain. The `resource` value uses the `mcp` hostname. With everything in place, a user's browser goes to the hostname the allowlist already includes, while token, registration and discovery requests from Anthropic arrive through the tunnel.